**Q: I put a thorough "when to use this" explanation in the body of my SKILL.md and kept the description to three words. Claude will find the explanation when choosing a skill, won't it?**

A: No. According to the skill-creator skill in Anthropic's financial-services repository, the `name` and `description` fields in the YAML frontmatter are the only fields Claude reads to determine when a skill gets used. The Markdown body is loaded only after the skill triggers, which is too late to inform that choice. For this reason the skill-creator skill calls it very important to be clear and comprehensive in the frontmatter about what the skill is and when it should be used.